**Minutes: architecture meeting on bringing Claude into a help-desk product**

*Item 1, evaluation.* The backend lead reported that existing OpenAI SDK code can call the Claude API through the OpenAI SDK compatibility layer. The group recorded its intended use, testing and comparing models, and limited it to the trial.

*Item 2, Apple client.* The Swift developers will try the Apple Foundation Models package, which exposes Claude as a language model within Apple's Foundation Models framework.

*Item 3, payment.* Linked billing, a Messages API feature, would let customers cover the Claude usage in the product through a Claude organization of their own. Someone confused it with service tiers. The chair clarified that service tiers concern capacity: they let a request draw on our organization's Priority Tier capacity.

*Item 4, Enterprise Frontier Safeguards.* An architect summarized this Messages API feature for background. Eligible organizations using Claude's most capable models receive Zero Data Retention (ZDR). Sealed Safety Data, the term for encrypted copies of prompts and responses, goes to storage the organization owns. Automated safety monitoring flags cases, and since Anthropic Human Review is always off, the organization staffs the review itself.

*Item 5, follow-up questions.* Could review happen in existing tools? Yes: the Safety Cases API supports listing Safety Cases, reading their flagged messages and sending the team's response. Could a vendor pass the safeguards on? Enterprise Frontier Safeguards for customer traffic allows it, provided the company is approved and the customers are eligible.